**I already have a working `messages.create` call in Python. What's the smallest change that makes Claude stream its reply?**

Add `stream=True` to the call and loop over what it returns. In the Claude Python SDK, that looks like this:

```python
stream = client.messages.create(
    model=model,
    max_tokens=1000,
    messages=messages,
    stream=True
)

for event in stream:
    print(event)
```

Here `client` is your SDK client, `model` is the model you've chosen, and `messages` is your list of conversation messages. The `model`, `max_tokens` and `messages` arguments stay as they were. Each pass through the loop gives you one stream event, so this code prints events and not just the text of the reply.